Which date belongs in the footer? The developer of a video-game trivia chatbot wants to tell players how recent its knowledge is, and she has found two different dates for Claude Opus 4.6.

They measure different things. The training data cutoff for Claude Opus 4.6 is August 2025, the point to which its training data extends. The reliable knowledge cutoff is May 2025, the date through which its knowledge is most extensive and reliable. May 2025 is the safer date to show players, since the months after it fall outside the most reliable range.

If the bot should know about later releases, the current models reach further. The reliable knowledge cutoff is October 2026 for Claude Opus 5.6 and Claude Sonnet 5.6, and June 2026 for Claude Fable 5.2 and Claude Haiku 5.5.